# A tour of the anthropics/launch-your-agent repository

launch-your-agent is Anthropic's Claude Code skill for building agents on Claude Managed Agents (CMA). The repository is a reference implementation under Apache 2.0. Anthropic marks it as not maintained and as not accepting contributions.

Getting a copy and opening Claude Code in it takes three commands, after which typing `/launch-your-agent` starts the skill:

```bash
git clone https://github.com/anthropics/launch-your-agent.git
cd launch-your-agent
claude
```

No installation step follows, since skills kept under `.claude/skills/` are picked up automatically whenever Claude Code is run inside this folder.

| Path | Contents |
|---|---|
| `.claude/skills/launch-your-agent/` | The main skill and its references |
| `.claude/skills/wrap-up/` | The companion skill, a close-out or status check for a built agent |
| `cma-primitives.md` | An inventory of CMA primitives and limits, taken from the public docs |
| `interview-to-config.md` | Background on how interview answers map to CMA primitives |
| `examples-bank.md` | Sourced example agents and production proof points |
| `ui/` | An example overview page and build sheet |

The first row does the central work. The main skill proceeds through 4 phases in a fixed order: interview → stage & launch → grade & iterate → run without you. Its references cover interview mapping, verified API call shapes, an examples bank and an overview template.

A primitive is one of the CMA building blocks that the skill composes into a solution. Readers who want the list of them and their limits should open `cma-primitives.md`, while those curious about how their answers turn into configuration should read `interview-to-config.md`.